**Q: I assumed the Benchling connector limits Claude to our internal data. Can published papers be part of the answer too?**

They can, if you want them to be. With the Benchling integration in Claude, bringing in public literature sources is a choice you make, and it puts your internal Benchling knowledge and external knowledge together in one place. A prompt like this asks for both:

"Compare the IC50 results from my last two Benchling experiments with recent PubMed articles on AAV stability."

The Benchling portion of the answer still follows the access permissions already set in Benchling.